During a migration, a travel company's developer must take the prompt-screening server offline and pause all inspection of Claude traffic. He doesn't want to rebuild the setup afterward.

In Inference hooks for Claude Enterprise, **Enforce verdicts** is the main control over whether the AI security server is contacted. While it is off, none of the check switches, such as **Check prompts and tool calls** or **Check files** (beta), sends anything. Turning it off stops all checks and keeps the configuration.

The change isn't instant. It takes about a minute to reach every Anthropic server, and requests already in flight complete under the old setting. He should turn it off, allow about a minute, and then shut the server down. The same delay applies when he turns it back on, and to changes in the check switches and their values.